`tool_use` is the stop reason that the Claude Messages API returns when one group of parallel tool calls contains both web search and a client tool, meaning a tool that your application runs. The API gives this value instead of `pause_turn` and holds the search back. Once the application returns its client tool results, the search is executed in that next request.

```json
"stop_reason": "tool_use"
```